**Briefing: Office Hours with Boris Cherny, the Spotify conversation**

*The series.* Office Hours with Boris Cherny is an interview series hosted by Boris Cherny, Creator of Claude Code at Anthropic. He talks with technical leaders about what is changing for their teams, covering how they build with Claude Code, how they design their organizations and how their workflows are shifting.

*The Spotify Q&A.* The installment titled "Asynchronous coding and the end of the IDE with Spotify" features Niklas Gustavsson, Chief Architect and VP of Engineering at Spotify. Its three announced themes are life after the IDE (integrated development environment), putting agents to work on 20 million lines of code, and why the fundamentals still apply.

*Headline figures.* The introduction to the interview states that 73% of pull requests at Spotify were AI-authored at that time, and that anyone with an idea could have a working prototype in an hour or two.

*The 20 million lines.* That number refers to Spotify's backend, which Gustavsson put at more than 20 million lines of code. He admitted he had been "a bit worried" about running agents in monorepos, the very large repositories that hold many components together, because earlier tools had shown issues with indexing and the like. His verdict on Claude was that "it works amazingly well in those repositories," with one condition: Spotify had to iterate on its CLAUDE.md files so that Claude understood the company's tooling. He named no model version for this observation.

*Infrastructure.* Cherny pointed out that Spotify had built Honk and had built background agents on the Claude Agent SDK, and he asked Gustavsson what in the culture or the people had led there.